To get a blocked claude.ai chat moving again, a member of a Claude Enterprise organization should edit the message that was denied, edit one that came before it, or open a new chat. Retyping a cleaned-up version underneath leaves the original in the transcript that every later request carries. This advice covers Claude Desktop and the mobile apps too. Attachments need attention: editing on the web or in Claude Desktop sends them again unless they are removed. These are the claude.ai recovery steps for Inference hooks, the feature that asks the organization's security server for a verdict before inference.